**An unauthenticated MCP server shows "Connect" in the Claude Office add-in**

Some MCP servers require no authentication, yet the Claude for M365 add-in may still present a "Connect" sign-in for them, which the server has no way to finish. On third-party platform deployments, an admin whose server is listed in `mcp_servers` corrects this on the server's entry. Running copies of the add-in can go on displaying "Connect" until their next reload. The setting to apply is:

```json
"discover": false
```